Sellers who want Claude to research accounts, research people, draw on buyer signals or produce personalized email can get those four capabilities through one marketplace plugin. It links Claude to an outside service and is presented as buyer intelligence for sellers. The plugin shares its name with that service, Humantic AI, and its maker is Humantic AI, Inc.